**Q: Right now I list every workspace and then throw away the ones that don't match certain user profiles. Is there a better way in the TypeScript SDK?**

Yes. Version 1.18.0 of the Anthropic TypeScript SDK, released on 2026-12-07, added a `user_profile_ids` filter for listing workspaces, so the filtering can be part of the list call.

Three other additions shipped in 1.18.0. Organization skills analytics gained `plugin_id`. Workspaces gained the `storage_capacity_reached` error code, which is worth adding to your workspace error handling. The eligibility list methods on beta user profiles got typed errors.